Railway, as a plugin for Claude Code, manages seven kinds of things on the Railway platform: services, environments, deployments, databases, object storage, networking and observability. Its marketplace listing names these areas together. Observability here means the monitoring side of the work, which the plugin handles with metrics and log queries.